**reportlab and pytesseract in the `pdf` skill's quick reference**

reportlab is named as the best tool for creating PDFs in the quick reference table of the `pdf` skill, which is part of the research-agent demo in anthropics/claude-agent-sdk-demos. The table lists two ways of using it, Canvas or Platypus. pytesseract is named in the same table as the best tool for OCR (optical character recognition) of scanned PDFs, with the note that the PDF is converted to images first.